The built-in `/tunnel-client doctor` command is the first tool to run when the tunnel client of a Claude Enterprise MCP tunnel never connects. It reports on DNS, TCP, TLS and a check called `local proxy`, and you fix whichever one fails. A full pass is not proof of health, though. The command also passes when the tunnel is at capacity and when the tunnel client's log shows `exceeds limit 100`, so look into those two causes next.